Two fields are still empty in the setup for a public aquarium's tank-feeding assistant: a domain in the proxy configuration and a host entry for the server certificate. The team has not yet decided whether credentials will be provisioned automatically or by hand, and the engineer wonders if the fields must wait.

They can be filled now. An MCP tunnel (research preview on Claude Platform) routes traffic to MCP servers in a private network, and every deployment needs the same two identifiers, with or without programmatic access. Both appear on the tunnel detail page in the Claude Console:

- The tunnel ID, which starts with `tnl_`.
- The tunnel domain, shaped like `abcd1234.tunnel.anthropic.com`.

The domain answers both blanks. It is the value of the proxy's `tunnel_domain`, and it goes in the server certificate's SAN.